Replacing earlier turns of a Claude conversation with a summary takes two steps. First, a call to `POST /v1/messages` summarizes what is in `messages` and returns a single `compaction` block and nothing else, ending with `stop_reason` `"compaction"`. Then, subsequent requests put that block at the start of `messages` and drop the turns it covers. The first step is triggered by the optional `compaction` parameter from the beta Messages API reference, which cannot be used together with `context_management`.